**Edge case: the Compliance API returns `transcript_read_server_busy` but there's no `retry-after` header to read. And what if it shows up night after night?**

Without the header, fall back to exponential backoff. Start with a 1-second wait, double it after each repeat, and stop growing at 60 seconds. Each retry should be the same request to the local session messages endpoint, unchanged, including its `page` value.

This 429 signals that too many large session transcripts are being read at once. It isn't a limit on your organization.

If the error keeps recurring across runs of your job, contact your Anthropic representative. Include the `request-id` response header from a failed call, so log that header whenever the error appears.